**`tools` and `disallowedTools` for removing built-ins**

`tools` and `disallowedTools` each offer a way to remove a built-in tool from Claude's context in the Claude Agent SDK. With `tools`, pass an array of the built-ins you want and omit the unwanted one. With `disallowedTools` (TypeScript) or `disallowed_tools` (Python), list the unwanted tool by its bare name. A scoped rule like `"Bash(rm *)"` does not remove the tool.

```typescript
// Omit Bash from the list of built-ins
options: { tools: ["Read", "Grep"] }

// Or name it directly
options: { disallowedTools: ["Bash"] }
```